**Lesson: repair, upgrade, or replace an MCP tunnel on Kubernetes**

Teams that run Kubernetes deploy MCP (Model Context Protocol) tunnels for Claude Enterprise with Helm, in a setup that includes a test tool call. Later changes to such an install fall into three kinds, and each has its own procedure.

**Repair** deals with setup itself. You can run setup again, revoke an unused CA (certificate authority), or correct a wrong domain or ID that setup stored.

**Upgrade** moves an install on release 3.0.0 or later to a new release. Do it for each install, and change no file until the release passes verification. A `3.0.0-alpha` release uses different values and image names, so contact your Anthropic account team for its steps before you create a token or upgrade.

**Replacement** is for a tunnel whose page in **Organization settings > Tunnels** shows "This is a beta tunnel". The artifacts of the research preview help you recognize one: the Helm chart, chart 2, carries the name `mcp-tunnel`, and the proxy image is `mcp-proxy`. A current install runs the proxy image `tunnel-gateway` instead. Never change the old install's chart, because with Argo CD or `helm template` nothing stops chart 3 from replacing it. Set up a new install named `mcp-tunnel-3` beside it and follow the Helm setup through the test tool call.

**Exercise.** Classify each case.

1. Setup stored a mistyped ID.
2. A cluster runs `mcp-proxy` from the chart `mcp-tunnel`, and the tunnel's page shows the beta banner.
3. A CA is left over and unused.

**Answers.** Case 1 calls for correcting the stored value. Case 2 is chart 2 from the research preview, so the tunnel is replaced. Case 3 is a setup repair: revoke the CA.